A plain Claude API request to Claude Haiku 5.5, with nothing said about thinking, already has thinking turned on. The mode in use is adaptive thinking, the only kind this model supports. A fixed token budget is not an option, and the API answers with a 400 error when a Claude Haiku 5.5 request includes `budget_tokens`, as this Python SDK argument does:

```python
thinking={"type": "enabled", "budget_tokens": 2048}  # 400 on Claude Haiku 5.5
```